# Architecture Sketch: Directory Rules for Claude Memory on a Key-Value Store

Memory for the Claude API memory tool (`memory_20250818`) need not live on disk, since your application chooses the storage and runs every operation that Claude requests. A key-value store has no real directories, so the handler must reproduce their rules. This Python sketch treats a directory as a key prefix.

```python
def members(store, path):
    return [k for k in store if k == path or k.startswith(path + "/")]

def delete(store, path):
    if path == "/memories":
        return "Error: the memory root cannot be deleted"  # own wording
    keys = members(store, path)
    if not keys:
        return f"Error: The path {path} does not exist"
    for k in keys:
        del store[k]
    return f"Successfully deleted {path}"

def rename(store, old_path, new_path):
    if old_path == "/memories":
        return "Error: the memory root cannot be renamed"  # own wording
    keys = members(store, old_path)
    if not keys:
        return f"Error: The path {old_path} does not exist"
    if members(store, new_path):
        return f"Error: The destination {new_path} already exists"
    for k in keys:
        store[new_path + k[len(old_path):]] = store.pop(k)
    return f"Successfully renamed {old_path} to {new_path}"
```

`delete` removes a directory together with everything beneath it, and `rename` moves files or whole directories without ever overwriting a destination. Both refuse the root, which matches the tool description: it tells Claude that `/memories` itself can be neither deleted nor renamed. Apart from the two marked lines, the strings are the recommended ones.

Text edits treat directories differently. When `str_replace` or `insert` names a directory, answer as if the file were missing: `Error: The path {path} does not exist. Please provide a valid path.` for `str_replace`, and `Error: The path {path} does not exist` for `insert`.

The sketch assumes paths that are already validated and canonical. Security safeguards are the developer's responsibility, so reject paths outside `/memories`, including traversal attempts such as `/memories/../../secrets.env`, before dispatching any command.